**How to tune where and how Claude Tag speaks in Slack**

These steps use the admin console for Claude Tag, the Team and Enterprise product in which Claude works in Slack channels. Settings live on scope pages: the organization-wide Slack page, each workspace's page and each channel's page. Each page has a General tab, holding the enable switch and the instructions, and an Advanced tab.

**Make a busy channel mention-only.** Open the channel's General tab and change `How Claude participates` from its default, `Respond automatically`, to `Only when @-mentioned`. Claude Tag then replies there only when someone mentions it. The choice exists per channel; workspaces and the organization don't have it. Channel members can make the same change by asking Claude Tag in Slack, unless `Channel member edits` is set to `Block`.

**Pick the model for new sessions.** The General tab of a workspace or channel holds `Model`, which sets the model new sessions start on. The choices come from the models your organization allows for Claude Code. A scope with no setting of its own takes its parent's. To set the model for the whole organization, use the `Model` row on the main Claude Tag page.

**Control membership by channel name.** Under Advanced on the Slack page and on each workspace's page are two pattern lists called channel name rules:
- Blocked channel patterns keep Claude Tag out of any channel whose name matches.
- Auto-join channel patterns add Claude Tag to new public channels.

Channel pages don't hold these lists, so set them at the workspace or Slack page level.